**Reading every page of a tunnel listing**

Oluwaseun inherits a sync script that tries to walk through his organization's MCP tunnels by sending page numbers 1, 2 and 3. He needs to repair the loop.

The script calls `GET /v1/organizations/tunnels` on the Admin API, which paginates with a cursor. The `page` query parameter takes an opaque string copied from the previous response's `next_page` field. The loop has three steps:

1. Omit `page` to fetch the first page.
2. Pass the returned `next_page` value as `page` in the following request.
3. Stop when `next_page` is `null`, which means there are no more results.

```bash
curl "https://api.anthropic.com/v1/organizations/tunnels?page=$NEXT_PAGE" \
    -H 'anthropic-version: 2026-10-21' \
    -H 'anthropic-beta: mcp-tunnels-2026-05-19' \
    -H "Authorization: Bearer $ANTHROPIC_API_KEY"
```

The endpoint is deprecated, superseded by `/v1/tunnels` on the Claude API, and will be removed after a migration window.